**Signing out of Claude for M365 and its effect on Outlook data**

Signing out of Claude for M365 in Outlook, or in an Office app that shares Outlook's storage, deletes Claude for Outlook data immediately after the user confirms. The deletion is not limited to the person who signs out: it covers every user's Claude for Outlook data in that storage. Deleted data cannot be recovered, because no server keeps a copy. Conversations in Excel, PowerPoint, and Word are kept, along with memory notes.